**Somebody toggled our org's discoverability setting. Is there one event for that in the Claude Compliance API?**

There are three rather than one. The activity feed at `GET /v1/compliance/activities` records an admin turning organization discoverability on as `org_discoverability_enabled`, and turning it off as `org_discoverability_disabled`. When an admin updates the discoverability settings, the feed records `org_discoverability_settings_updated`. The matching response objects are `OrgDiscoverabilityEnabled`, `OrgDiscoverabilityDisabled` and `OrgDiscoverabilitySettingsUpdated`.

To follow every discoverability change, filter on all three values:

```
GET /v1/compliance/activities?activity_types[]=org_discoverability_enabled&activity_types[]=org_discoverability_disabled&activity_types[]=org_discoverability_settings_updated
```

Keep paging until `has_more` is `false`, because a page can hold fewer than `limit` activities while more remain.